**Briefing: the hook-development skill in plugin-dev**

*Purpose.* The hook-development skill is part of plugin-dev, Anthropic's toolkit for building Claude Code plugins. It is meant for developers who are creating event-driven automation, validating operations or enforcing policies in a plugin.

*Two kinds of hook.* Prompt-based hooks rely on LLM decision-making, and they are the kind the skill recommends. Command hooks serve deterministic validation.

*Events.* Nine hook events are covered: PreToolUse, PostToolUse, Stop, SubagentStop, SessionStart, SessionEnd, UserPromptSubmit, PreCompact and Notification.

*Other topics.* The skill explains hook output formats and JSON schemas, security best practices and input validation, and the use of `${CLAUDE_PLUGIN_ROOT}` to keep paths portable.

*Contents.* A core SKILL.md comes with three sets of three resources. The example hook scripts are validate-write, validate-bash and load-context. The reference docs treat patterns, migration and advanced techniques. The utility scripts are `validate-hook-schema.sh`, `test-hook.sh` and `hook-linter.sh`.

*Triggers.* Its trigger phrases include "create a hook", "add a PreToolUse hook", "implement prompt-based hooks" and "block dangerous commands".

*Link to the guided workflow.* One of the hook utilities also appears in the toolkit's `/plugin-dev:create-plugin` command, which runs `validate-hook-schema.sh` and `validate-agent.sh` among its validation utilities. That command loads relevant skills automatically, puts clarifying questions to the developer in every phase, generates agents with AI assistance through agent-creator, and leads the developer through testing and verification.